The Claude Platform is what Anthropic presents as the place to build frontier agents. In Anthropic's description, it brings together four kinds of components that are designed to work together: frontier models, harnesses, context management and infrastructure. Its model lineup lists four Claude models, which are Fable 5.1, Opus 5.5, Sonnet 5.5 and Haiku 5.5.